A city-services chatbot tells a resident which streets allow overnight parking, but the rules have changed. The logs show that Claude Sonnet 5.5 had a search tool and never used it. The system prompt includes a cost-saving line: "minimize tool calls."

On chat and knowledge-work tasks, Claude Sonnet 5.5 sometimes answers from its training knowledge when a web search would have caught changed details, such as what is allowed, required, or charged. Research and support products feel this most, because their answers depend on current details.

The first fix is to read the prompt for language that discourages tool use and delete it. Besides "minimize tool calls," look for phrases like "only use tools when strictly necessary." After that, a product with a search tool can add a system prompt instruction to check specifics that may have changed since training.